Retries and other client options keep working when you call an endpoint outside the documented Claude API from the Anthropic Python SDK. The library's types cover the documented API, so for anything beyond it you use the client's HTTP verb methods, such as `client.get` and `client.post`. Below, a client configured with `max_retries=5` posts to the placeholder path `/foo`, and the result is read with `.json()`.

```python
import httpx2
from anthropic import Anthropic

client = Anthropic(max_retries=5)

response = client.post("/foo", cast_to=httpx2.Response, body={"my_param": True})
print(response.json())
```